`Turn.content` is treated as markdown when the turn's role is `"system"`, `"user"` or `"assistant"` in a hillclimb transcript (state schema v2, Claude API skill eval tooling). The assistant's extended thinking has a separate home, the optional `thinking` string, which the report presents as collapsible.

```json
{ "role": "assistant",
  "content": "**Total:** 42 items",
  "thinking": "Add the two shipments first." }
```